The module `tests/_alias_httpx.py` contains just `import httpx2` and `httpx2.alias_httpx()`, which makes `httpx` resolve to `httpx2`, the fork behind `anthropic` Python SDK 1.x. Two entries under `[tool.pytest.ini_options]` in `pyproject.toml` load it early: `addopts` and `pythonpath`. The equivalents in `pytest.ini`, `setup.cfg` or `tox.ini` work the same way. If `addopts` already has a value, merge the `-p` flag into it instead of overwriting it.

```python
# tests/_alias_httpx.py
import httpx2

httpx2.alias_httpx()
```

```toml
# pyproject.toml
[tool.pytest.ini_options]
addopts = "-p tests._alias_httpx"
pythonpath = ["."]
```